An amateur chess league holds its final in a video session, and Wanjiru wants spectators to watch it on an outside streaming site. She has a server address, a key and a public viewing link, and her app runs on Linux.

The Zoom Video SDK for Linux handles RTMP live streaming through the Live Stream Helper (`IZoomVideoSDKLiveStreamHelper`). The singleton-hierarchy guide in the partner-built Zoom plugin (anthropics/knowledge-work-plugins) checks permission first and starts only when `canStartLiveStream()` returns `ZoomVideoSDKErrors_Success`:

```cpp
IZoomVideoSDKLiveStreamHelper* stream = video_sdk_obj->getLiveStreamHelper();
ZoomVideoSDKErrors canStream = stream->canStartLiveStream();
if (canStream == ZoomVideoSDKErrors_Success) {
    stream->startLiveStream("rtmp://...", "stream-key", "broadcast-url");
}
```

The arguments are the RTMP URL, the stream key and the broadcast URL, in that order, and `video_sdk_obj` is the SDK singleton. `stopLiveStream()` ends the broadcast, and `isInLiveStreamingMode()` checks status. Status changes reach Wanjiru once she implements `onLiveStreamStatusChanged()` in the delegate, her event-callback object.